**I'm writing a parser for `provider_config` on the Compliance API's `org_external_storage_created` activity. What fields do the AWS and Google variants have?**

This activity, returned by `GET /v1/compliance/activities`, marks an organization registering a bucket it owns as External Storage. The two `provider_config` shapes both have `bucket_name` and `region` and differ in one identifier.

The AWS shape has type `"aws"` and describes an Amazon S3 bucket. Its fields are `account_id` (the ID of the AWS account that owns the bucket), `bucket_name` and `region` (the bucket's AWS region).

The GCP shape has type `"gcp"` and describes a Google Cloud Storage bucket. Its fields are `bucket_name`, `project_number` (the number of the Google Cloud project that holds the bucket) and `region` (the bucket's Google Cloud region).

All of these values are strings, and `type` is marked optional in both shapes.